**"Storage can't be attached for transcripts yet." Is that something I can correct?**

*I sent `safeguards_storage` and `transcripts_storage` together and got a 400 saying roughly that.*

That one goes to your Anthropic account team, and so does a `check` of `already_registered`. In Enterprise Frontier Safeguards (beta), when the Admin API attach request refuses the bucket named in `transcripts_storage`, most other failed checks are yours to fix: do what the `message` says and send the request again. The `transcripts_support` check is separate and is handled by bucket type.

Note the state of your workspace too. A failed check changes nothing, so the `safeguards_storage` you sent in that same request was not attached either, even though the refusal concerned the transcripts bucket.